The approval gate is step 5 in the log-email example of the crm-autopilot skill, part of Anthropic's small-business plugin. In that example the email activity is written to the HubSpot deal inline, with no separate gate, because the user explicitly asked for it by saying "Add this thread to the deal." The skill also makes no announcement about creating a contact, since the sample contact, Sarah Lin, already existed in HubSpot.